**How to work through a Rebalance Rationale Memo draft as the advisor**

Claude for Financial Advisors, Anthropic's plugin of ready-to-run workflows for Claude Cowork, keeps its memo template at `skills/portfolio-rebalance-review/templates/rebalance-rationale-memo.md`, inside the portfolio-rebalance-review skill. The header labels the document a Claude draft for advisor review, and the steps below follow the template's order.

1. Read Client Objective & IPS Reference, where IPS stands for investment policy statement.
2. Confirm the reason for acting under Trigger for Action. The template offers five checkboxes:

```
- [ ] Allocation drift beyond IPS bands
- [ ] Cash to deploy / withdrawal to fund
- [ ] Tax-loss harvesting opportunity
- [ ] Model change / strategy update
- [ ] Client-directed request
```

3. Check the details line beneath the boxes. It should explain what drifted, the size of the drift, and the cause, such as market movement or flows.
4. Go through Adjustments & Rationale, then Tax & Cost Considerations, then Alternatives Considered.
5. Compare Client Restrictions Honored with what you know of the client. This section covers items such as ESG screens, concentrated or legacy positions and lockups, and it says "none on file" when the client has no restrictions recorded.
6. Read Open Data-Quality Items, which the template numbers 6a.
7. Finish with Approval, the last section.

According to the plugin's README, the advisor must also explicitly approve any action that writes back to an external system, such as CRM updates or client drafts.